**Q: When gifting was still open I bought my mom a Claude subscription and chose to have it emailed. She isn't sure what to look for. What did she actually get?**

With email delivery, your mom received the Claude gift subscription directly in her inbox. That email included the personalized message you wrote and a redemption button. Telling her a phrase from your message may help her search for it. This describes gifts bought while purchasing was available, as Claude gift subscriptions can't be bought at present. Her gift expires 365 days after the date you purchased it, so it's worth finding the email before then.